A freelance infrastructure consultant, Tomasz, wants a quick look at a few of the places where a client's Anthropic traces are delivered. He doesn't need the whole list for a first check, and he wonders whether he can cap how many come back.

He can. In the Anthropic Terraform provider (public beta), the `anthropic_telemetry_destinations` data source lists telemetry destinations, the endpoints that receive exported traces. It has two arguments, and both are optional: `max_items`, a Number, and `workspace_ids`, a List of String that filters by workspace.

`max_items` sets the maximum number of items to fetch:

```hcl
data "anthropic_telemetry_destinations" "sample" {
  max_items = 5
}
```

Setting it to 0 doesn't return an empty list. When `max_items` is 0 or unset, all items are fetched, so Tomasz removes the line when he wants the full inventory.